A fleet-maintenance assistant on Claude Sonnet 5.5 logs the response header that explains why earlier reasoning was rejected. The header names one cause, so the developer estimates a one-line repair. She then notices that the kind reads `multiple`.

That header belongs to preserved thinking, the Claude API check that a replayed `thinking` block still sits behind the same system prompt, tools and messages that produced it. When several edits land on the same request, the API reports only the earliest: the diagnosis header names the first failing block's cause, and the kind says `multiple`. The other edits are real but unlisted, so an estimate based on the header alone is too low.

To see them all, she runs the `prefix_diff.py` script on the first-break pair, the two requests between which the conversation first broke. Every line it prints is one edit with its own site in her code.